Right and Below are the two Reading Pane settings, found in the View menu of Outlook on Mac, under which add-ins are available according to Microsoft. One of them must be active for Claude for Outlook, the add-in that brings Claude into the inbox and calendar. Once a message is selected, its button, labeled Claude, is either directly on the toolbar or behind the ellipsis button there.